# Sorting the rules: what Anthropic enforces and what SPIRE merely supplies

A team weighing SPIRE against a commercial SPIFFE product for Claude API access needs to know which requirements follow it to any issuer. Anthropic's Workload Identity Federation accepts OIDC-compatible JWT-SVIDs (signed tokens whose `sub` is the workload's SPIFFE ID) from any SPIFFE implementation.

## Enforced by Anthropic for every issuer

**Issuer match and key lookup.** For an issuer registered in `discovery` mode, Anthropic checks the token's `iss` claim against the registered federation issuer, then pulls the JSON Web Key Set (JWKS) by way of that issuer's discovery document. The JWT-SVID spec mandates neither `iss` nor `iat`, and Anthropic requires both, so the issuer must be configured to populate them.

**Lifetime ceiling.** The token-exchange endpoint turns away any identity token that lives longer than the federation issuer's configured maximum, 1 hour unless changed. Switching away from SPIRE does not remove this check.

## Specific to SPIRE

**How the issuer URL is set.** SPIRE spreads it across two files that must agree. `jwt_issuer = "https://oidc-discovery.prod.example.com"` on SPIRE Server becomes `iss` in each token. `domains = ["oidc-discovery.prod.example.com"]` on the OIDC Discovery Provider fixes the host that serves the discovery document and JWKS. The URL they share is the one registered with Anthropic.

**How tokens stay fresh.** SPIRE's JWT-SVIDs last 5 minutes by default, which calls for constant rotation. spiffe-helper supplies it by connecting to the SPIRE Agent socket, fetching a token for the given audience, writing it to a file and fetching again ahead of expiry. Daemon mode is its default behavior, and `daemon_mode = true` just spells that out.

With another issuer, the discovery endpoint and JWT-SVID retrieval are configured according to that product's own documentation.